**Restricting chats to a time window**

A time window on the Claude API compliance endpoint `GET /v1/compliance/apps/chats` is built from RFC 3339 date-times. An exclusive start uses `gt`, an inclusive start `gte`, an exclusive end `lt`, and an inclusive end `lte`. Those bounds belong to the `created_at` query object when the window concerns creation time and to the `updated_at` object when it concerns update time. One caution applies to the latter: pairing it with `user_ids[]` is deprecated, with rejection after 2026-09-22.